The **Add a connector** dialog in Claude Tag offers two routes to Google. The first is Google sign-in, reached through the **Google Drive**, **Google Calendar**, or **Gmail** entry. The second is a GCP service-account key, reached through the **Custom connector** entry. Whichever route an admin takes, it creates a credential and an allowed-websites rule for the Google hosts that the connector uses.